**Briefing: Microsoft 365 connector additions in Claude Desktop on third-party (3P), Dec 10, 2026**

**What was announced.** The Claude changelog entry of Dec 10, 2026 reported that the Microsoft 365 connector built into Claude Desktop on third-party (3P) now works with more kinds of content. The new items are SharePoint lists, SharePoint HTML pages, OneNote and sharing links. Each one is available only as far as the connector's permission settings allow.

**Who it applies to.** Claude Desktop on third-party (3P) is the form of the desktop app that sends model inference through a provider the organization configures. It serves organizations that route Claude Desktop through their own inference provider, and the additions were announced for that version.

**People search.** The same update extended people search, so a user can now find a coworker's contact details through the connector.

**Changes to SharePoint content.** By default, the user is asked to confirm before a SharePoint list or page is changed or published. The confirmation covers both kinds of SharePoint content and both kinds of action: an edit to a list, an edit to a page, and publishing either one.

**How the entry was filed.** The changelog listed the item under the product Claude, the feature Plugins, the surface Desktop, and the department "IT and admins." Its title was "SharePoint lists and OneNote now in Claude Desktop on third-party (3P)."